**Decision guide: intervening in a running outcome**

A Claude Managed Agents (beta) outcome is a task set by a `user.define_outcome` event, which the agent revises under a grader until a terminal result arrives. The right intervention depends on what you want.

**You want the agent to continue.** Send nothing. It works until the outcome is terminal without encouragement, so "keep going" prompts should be left out.

**You want the same goal approached differently.** Send a `user.message` with the adjustment. Such steering is available mid-outcome but never required. A session waiting on you at `stop_reason: requires_action` normally rejects it with a 400, as does one paused at `budget_reached`. With async tools, the message is usually accepted at `requires_action`.

**You want to stop.** Send `user.interrupt`. The current outcome is paused and marked `result: "interrupted"`, and the session goes `idle`. This does not work during a budget pause: there the event is accepted but has no effect, and the outcome stays active.

**You want a different goal.** Only one outcome runs at a time, so the current one has to end first. Wait for a `span.outcome_evaluation_end` whose result is `satisfied`, `max_iterations_reached`, `failed` or `interrupted`, then send the new `user.define_outcome`. Since `interrupted` is among the terminal results, interrupting and then defining a new outcome is a way to switch early.

**You want to discuss the result.** Once an outcome is terminal, the session remains usable for conversational turns. It keeps its history, including across chained outcomes.